Staying within token limits and keeping Claude focused are the two reasons to be selective about how much of a GitHub repository goes into a Claude project. The files and directories at the center of the current task belong in the selection, and files that aren't needed should stay out. In Claude's GitHub integration, that selection is adjusted with the "Configure files" icon.